**GitHub MCP server config is written. What options hook it up to an agent?**

Hand it to `ClaudeAgentOptions` and open a `ClaudeSDKClient`. This is the setup in the Claude Cookbook observability agent notebook (September 12, 2025) for the Python Claude Agent SDK, where `github_mcp` describes the MCP (Model Context Protocol) server and Docker must be running:

```python
import os
from claude_agent_sdk import ClaudeAgentOptions, ClaudeSDKClient

github_mcp = {
    "github": {
        "command": "docker",
        "args": ["run", "-i", "--rm", "-e", "GITHUB_PERSONAL_ACCESS_TOKEN",
                 "ghcr.io/github/github-mcp-server"],
        "env": {"GITHUB_PERSONAL_ACCESS_TOKEN": os.environ.get("GITHUB_TOKEN")},
    }
}

async with ClaudeSDKClient(
    options=ClaudeAgentOptions(
        model="claude-opus-5-5",
        mcp_servers=github_mcp,
        allowed_tools=["mcp__github"],
        disallowed_tools=["Bash", "Agent", "WebSearch", "WebFetch"],
        permission_mode="acceptEdits",
        setting_sources=[],
    )
) as agent:
    await agent.query("Search for the anthropics/claude-agent-sdk-python repository.")
```

Keep `disallowed_tools`: it is what restricts the agent to MCP tools, because `allowed_tools` only controls permission prompting. The empty `setting_sources` list leaves out user and project settings, so only the servers configured here are used.